**Legal is still reviewing the EFS terms, and IT wants the staff org now**

*The Claude organization that serves our customers has Legacy ZDR across the whole org. Could IT create the employee organization this week and let legal accept the terms afterward?*

That order loses the copy. Organization-wide Legacy zero data retention (Legacy ZDR) on your customer-traffic organization carries over to a new internal organization, the separate one for staff use of Claude, only when the Enterprise Frontier Safeguards (EFS) terms are accepted before that organization is created. An internal organization created ahead of acceptance doesn't receive it.

Have the terms accepted first, then create the organization. The link between the two organizations can't be undone, and EFS is in beta.